Accepting the Claude Console's suggested audience of `https://api.anthropic.com` on a federation rule causes a mismatch with a default Helm install of Claude Platform MCP tunnels (research preview). The chart's default is the bare `api.anthropic.com`, and authentication succeeds only when both strings are byte-for-byte identical. One fix is on the rule's side: set its audience to `api.anthropic.com`. The other keeps the rule as suggested and puts `https://api.anthropic.com` in the chart's `values.yaml`, under the key `api.wif.audience`.